**Auditing a store's recent changes, then zooming in on one memory**

Reviewing recent activity in a Claude Managed Agents memory store (beta) starts with the store's version history, which arrives with the latest change at the top. A store ID alone requests history for the store, and a memory ID narrows the output to one memory. In Python:

```python
versions = client.beta.memory_stores.memory_versions.list(
    store.id,
    memory_id=mem.id,
)
for version in versions:
    print(f"{version.id}: {version.operation}")
```

Given that ordering, the version one step behind the newest has the ID `versions.data[1].id`. The method doing the work is `memory_versions.list`.